While inheriting a newsroom's reporting scripts, a developer finds two unlabeled secrets in the vault and is tempted to try each against random endpoints to learn what it does. The first characters of a Claude Platform key already identify its type.

A secret starting with `sk-ant-admin01-` is a Console Admin API key. Its Compliance API scopes were fixed by timing: it holds `read:compliance_activities` if it was created while the Compliance API was on for the organization, and it reaches Safety Cases if it was created while the Safety Cases API was available.

A secret starting with `sk-ant-api01-` is an Enterprise Admin API key, which carries whichever scopes were selected at creation. When such a key holds nothing but Compliance API scopes, it also goes by the name Compliance Access Key. The prefix settles the type only, so the exact scopes need a further check.